**`offline_access` and Claude connectors**

`offline_access` is the OAuth scope that Claude appends to its request in order to obtain a refresh token for a remote MCP server. Claude adds it on one condition: the connector's authorization server metadata lists `offline_access` in `scopes_supported`. The document that counts here is the authorization server's own metadata. It is a different document from the MCP server's protected resource metadata, which has a `scopes_supported` field of its own that Claude reads for the default scopes to request.